Users of Claude Code keep the ability to choose a lower effort level even after an admin has imposed a cap, since the admin's limit only sets the highest level allowed. In Anthropic's words, "Users can still pick a lower level." The admin setting that sets this ceiling is called `maxEffortLevel`.